# Decision Guide: Awkward Cases in the modernize-verify Fresh-Input Check

The `/code-modernization:modernize-verify` command in the Code Modernization plugin has Claude run legacy and modernized code on newly invented inputs and compare the outputs. Its instructions settle several awkward cases. `leftOut` is a list in `test-runs.json` that shows a person what the check did not cover, and `$system` is the system name.

**Should malformed records be tried?** A malformed record has a field that breaks the input's own format: blanks or letters in a numeric field, a stray tab, a wrong length, a blank line. Such records have no end, and the old system tolerates each in its own odd way. Read "What must stay true" in `analysis/$system/INTENT.md`. Try them only if it says behavior must match exactly, quirks included, or if no `INTENT.md` exists. Otherwise use valid records and add one `leftOut` line saying malformed records were not tried and why.

**The outputs differ.** Mask only what legitimately varies, and say why; one regex beats a list of byte ranges. Runtime-generated text, such as an exception message, is not product output, so print only its class or mask it. Report any other difference as a finding, and never hand-edit an output.

**One side legitimately writes no file.** Save an empty file so that a person can approve the difference.

**The legacy refuses an input.** Find the cause by running its loader by hand, leave the input out, and record it in `leftOut` with the reason.

**The command is being run again.** Keep `fresh-cases.json` and any `approvedDifference` a person added, then add new inputs.

**The legacy cannot run here at all.** Say so plainly. The proof is then trace-based and the verdict cannot be PROVEN. In `test-runs.json`, set `legacy.ran` to `false` and give a `why`.